**Helm complains about a conflict while I bring autoscaled servers back**

*Mid-upgrade on self-hosted Claude Managed Agents, Kubernetes. Also, what should I tell on-call to expect when autoscaling comes back on?*

For the conflict, follow the documented fix for `.spec.replicas` conflicts. That is the prescribed response when Helm reports one while you restart autoscaled servers that were stopped for an upgrade, rollback or restore.

As for on-call, warn them of a short dip to a single server. The restart takes two `helm upgrade` runs: the first adds `--set server.autoscaling.enabled=false --set server.replicas=2`, and the second, once the servers are ready, omits those options to re-enable autoscaling. The number of servers briefly drops to one at that second run, and this is expected behavior.